**Fact-checking notes for a conference talk on Claude Opus 5.5**

A speaker sent draft slides about running Claude Opus 5.5 in production. These are the reviewer's margin notes on the citations.

*Slide 4: "Why and how the model was deployed," cited to the system prompt.* The citation names the wrong document. Deployment decisions for Claude Opus 5.5 are recorded in its system card, alongside the safety evaluations. The mix-up is easy to make because the titles look alike, so check the domain. The system card is on www.anthropic.com, at https://www.anthropic.com/claude-opus-5-5-system-card. The system prompt, which is the prompt the model uses on claude.ai and in the Claude apps, belongs to the release notes on platform.claude.com.

*Slide 9: "Batching cut our bill in half," no citation.* The claim agrees with the published rate, since Batch API requests for Claude Opus 5.5 get a 50% discount on input and output. Audience members who want to estimate their own savings will need the batch discounts, so add https://platform.claude.com/docs/en/about-claude/pricing, the Claude Platform Pricing page with the full price list.

*Slide 10: "Cache reads cost $0.20 per million tokens."* Name the model on the slide. That price for reading from the prompt cache is correct for Claude Opus 5.5, but cache read pricing differs by model, and listeners on another model would carry away the wrong number. Prompt caching rates appear in the same full price list as the batch discounts, so one Pricing link can support slides 9 and 10.

*Slide 12: "The latest Opus."* Reword this line. Claude Opus 5.5 is a legacy model that remains available, and Claude Opus 5.6 is the current Opus model.